A systems administrator has `https://idp.example.com/.well-known/openid-configuration` on her clipboard and is about to paste it into the Claude Desktop on 3P settings for Workforce Identity sign-in to Vertex AI. She isn't sure the whole address belongs there.

It doesn't. In the `inferenceVertexWorkforceOidc` object (since version 1.10628.0), which describes the organization's OpenID Connect identity provider, `issuer` takes the HTTPS discovery URL without `/.well-known/openid-configuration`. She should check the `issuer` value inside the discovery document: if it ends with a slash, her entry ends with one too.

The alternative is to omit `issuer` and give two HTTPS endpoints, which are used together when no issuer is set:

```json
{
  "inferenceVertexWorkforceOidc": {
    "clientId": "<client ID>",
    "authorizationUrl": "https://idp.example.com/authorize",
    "tokenUrl": "https://idp.example.com/token"
  }
}
```